Giving Claude every tool that a remote Model Context Protocol (MCP) server offers takes no per-tool setup in the Messages API. With the beta MCP connector, tools are enabled unless configured otherwise, so the optional `default_config` and `configs` objects can be left out. For a server defined in `mcp_servers` as `google-calendar-mcp`, the entry to add to `tools` is a two-field `mcp_toolset`:

```json
{"type": "mcp_toolset", "mcp_server_name": "google-calendar-mcp"}
```